Before a Claude Enterprise rollout at a publishing house, Andrés has a dozen department heads each proposing a monthly limit by their own logic. The numbers bear no relation to one another, and he can already see the arguments when two similar roles end up with different amounts.

He doesn't need to invent a scheme. The Claude Enterprise consumption guide recommends defining consumption tiers by role type before rollout: light, standard and power. With tiers in place, spend caps, the monthly limits on usage, are assigned and adjusted consistently.

To sort roles into tiers, Andrés should look at which surfaces each group uses. Chat is the lighter surface, while Claude Code and Cowork consume more per session. Editors who only chat will draw less per session than the web developers working in Claude Code. He picks a tier for each group and notes why.